`IZoomVideoSDK` is the root object of the Zoom Video SDK, and features are reached from it through helpers such as `getAudioHelper()`. The singleton hierarchy guide for the Video SDK on Windows, part of the partner-built Zoom plugin in the anthropics/knowledge-work-plugins repository, sets this beside the Zoom Meeting SDK. That SDK has a different root object, `IMeetingService`, and its features are accessed through controllers such as `GetMeetingAudioController()`.